**The Allow choice for personal connectors in Claude Tag**

Allow is one of the choices on the prompt that Claude Tag shows before using your personal connectors, the tools set up in your own Claude account, in a channel. With Allow selected, Claude posts its responses directly. It first checks each response and holds any that look sensitive so that you can review them. The check can miss things.